**Upgrade checklist: Claude Code 2.1.229 through 2.1.233**

Use this list when moving an installation past the releases of August 12 to 14, 2026.

- [ ] **Windows self-hosted runners pass `--base-dir`.** Claude Code 2.1.229 (August 12, 2026) made the flag mandatory at startup on Windows, where no default checkout directory exists.

```
claude self-hosted-runner --base-dir <directory>
```

- [ ] **Runner operators know about hooks.** The same release added support for server-supplied Claude Code hooks in self-hosted runner sessions, which matched how managed environments behave.

- [ ] **Users of `/commit-push-pr` know that some commands lost auto-approval.** As of 2.1.229, git and gh commands with dangerous flags were no longer auto-approved. `--force`, `--amend` and `--no-verify` were the named examples, and the list was not exhaustive.

- [ ] **Notes on Bash input redirection name the right version.** Claude Code 2.1.232 (August 13, 2026) permission-checked `< file` redirections like their argument spellings on all platforms. One day later, 2.1.233 (August 14, 2026) reverted the change, with a narrower version announced for a later release.

- [ ] **Organizations with Fable access have set up consent.** Version 2.1.232 offered Fable 5 as an advisor in `/advisor` again. The offer applied to organizations with Fable access, and usage-credits consent is set up through `/model fable`.

Confirm the installed version on each machine with `claude --version`.